# The cost of `"drop_block"`

`"drop_block"` is the `thinking.block_binding.prefix_mismatch_behavior` value, enabled by the beta header `thinking-binding-controls-2026-08-01`, that makes the Claude API discard thinking blocks invalidated by earlier changes. It can raise cost and can affect output quality and latency. A preserved-thinking model such as `claude-opus-5-6` can spend extra output tokens working out reasoning that it is no longer able to read. Dropping also invalidates the prompt cache, starting at the first dropped block and continuing through everything after it.